**Setting `prefix_mismatch_behavior` to `"drop_block"` made our 400s on Claude Fable 5.2 disappear. Any reason not to leave it that way permanently?**

There is one: dropping blocks can raise output tokens. Treat `"drop_block"` as a stopgap while you fix the underlying edits.

The setting decides what happens when Claude Fable 5.2's prefix check fails, meaning your code changed `system`, `tools`, or earlier messages and then sent thinking blocks back. The default, `"error"`, returns a 400 and suits production code where a mismatch can only be a bug. With `"drop_block"`, which requires the `thinking-binding-controls-2026-08-01` beta header, the affected blocks are removed and the request continues without that reasoning.

Monitor whichever signal your choice produces: the 400 errors, or the `input_transformations` entries.